A junior C# developer is told to make the class that wraps the video library clean up predictably, exactly once. He asks what the finished class should look like.

The Zoom plugin's Windows Video SDK guide, in Anthropic's knowledge-work-plugins repository, gives a recommended `IDisposable` fix for `ZoomSDKInterop`. A `_disposed` flag records whether disposal has happened. The `~ZoomSDKInterop()` finalizer calls `Dispose(false)`, while the public `Dispose()` calls `Dispose(true)` and `GC.SuppressFinalize(this)`. The protected virtual `Dispose(bool disposing)` calls `Cleanup()` only when `disposing` is true and the object is not already disposed.

```csharp
public class ZoomSDKInterop : IDisposable
{
    private bool _disposed = false;

    ~ZoomSDKInterop()
    {
        Dispose(false);
    }

    public void Dispose()
    {
        Dispose(true);
        GC.SuppressFinalize(this);
    }

    protected virtual void Dispose(bool disposing)
    {
        if (!_disposed)
        {
            if (disposing)
            {
                Cleanup();
            }
            _disposed = true;
        }
    }
}
```